A teacher taking over a sixth-grade class in the middle of a unit asks what a given lesson is aiming at and what students are assumed to know already. ELA plans from Anthropic's `k12-lesson-plan-creation` skill answer this under "Learning goal," the second of five sections, in three parts.

The Big Idea is an enduring understanding, written in one sentence tied to the text and unit. SWBAT bullets then name specific sub-skills. These are drawn from learning components in the Learning Commons Knowledge Graph, a Claude connector that provides access to academic standards across all 50 states and the progressions beneath them. Last comes the Prerequisite: the prior standard by code, its gist, and one sentence on the prior knowledge assumed. The new teacher can check her class against that sentence.